**We operate a power utility and our team defends it, so I assume we belong in the top tier of Claude's Cyber Verification Program, Specialized Access. Correct?**

Probably not. Most critical infrastructure organizations working on defense don't need Specialized Access, and Defense Access suits most operators. In the Cyber Verification Program (CVP), Specialized Access is for organizations specifically focused on red teaming systemically important infrastructure.

To qualify, you need to show that you're authorized to test these types of systems, and detail the activities you can't accomplish in the Red Team Access tier. Anthropic reviews every Specialized Access application in depth, in collaboration with the US government.